Lucía has a long Claude Code conversation going in one terminal tab. In a second tab she installs an add-on from the shell, sees the success message, and switches back. The new commands aren't there, and she doesn't want to abandon her conversation to get them.

Installing with `claude plugin install` happens outside any session, so loading the plugin is a separate step. There are two options: start a new Claude Code session, or run `/reload-plugins` in a session that's already open. Lucía takes the second and types this in her existing conversation:

```text
/reload-plugins
```

To check the result, she types `/` and looks for the plugin's skills, which appear in the form `/<plugin>:<skill>`. For the `commit-commands` plugin, `/commit-commands:commit` shows up.